Priya's nightly script runs Claude Code unattended to tidy a data pipeline repository, and it names a second model to advise the first. The job finished normally, but her captured error output held a complaint about the two models.

Her script launches Claude Code in non-interactive mode with the `--advisor` flag, and the advisor she chose is less capable than the main model. In that case, provided the run isn't a background session, Claude Code starts the run anyway and writes this warning to stderr:

```text
"<advisor>" cannot advise "<main model>" (the advisor must be at least as capable as the main model). The advisor will not be used for the main model.
```

An interactive session writes this particular warning only to the debug log. Priya can clear it by naming a higher-ranked advisor or running a lower-ranked main model.